**My nightly scheduled task used to run unattended. Since the automatic copy in Claude Desktop on 3P, it keeps waiting for me. Why?**

Its permission mode probably didn't come along. When Claude Desktop on third-party (3P) automatically copies scheduled tasks from an earlier third-party configuration, it handles permission modes in two ways. A task that ran on **Auto** or in bypass permissions mode lands on **Auto**, provided the app offers that mode. Every other task lands without a permission mode.

A task without its mode pauses for you whenever a run needs an approval. Set the task's permission mode again to end that. If the copy ran on a version before 5.11492.0, every task waits for approvals until you reset its mode.